A choir director rehearses online through a Zoom call embedded in the choir's site. Singers need their own microphone button, and she needs to silence one noisy line or the whole group at once.

Her web developer finds the audio controls in the Component View skill of the partner-built Zoom plugin (anthropics/knowledge-work-plugins), which documents the Zoom Meeting SDK Web Component View. `client.mute()` acts on the current user: `true` mutes and `false` unmutes. The other two methods affect other people and are host only.

```javascript
// Mute/unmute self
await client.mute(true);  // mute
await client.mute(false); // unmute

// Mute/unmute specific user (host only)
await client.muteAudio(userId, true);

// Mute all (host only)
await client.muteAllAudio(true);
```

The singers' button therefore calls `mute`. The director's controls call `muteAudio` with a user's ID, or `muteAllAudio` for everyone, and she has to be the meeting's host to use them.